After a busy weekend, Devon, who manages a neighborhood restaurant, finds a pile of feedback waiting. Instagram has friendly questions and some spam under a photo, a few people have responded to a Threads post, and two diners have left Google reviews. He would like to work through all of it from Claude.

According to its listing in the Claude marketplace, the Windsor.ai for Social Media plugin handles each of these, with different actions per network. On Instagram it can reply to comments, hide them or delete them. On Threads it can answer replies. On Google it can reply to reviews.

Devon could answer the Instagram questions, hide or delete the spam, respond to the people on Threads, and write back to both diners. The listing names hiding and deleting for Instagram comments only. The plugin works from Claude through Windsor.ai.